**Q: No SDK handy. Can someone show me a plain curl command for setting a workspace rate-limit override?**

This command calls the Claude API's Set Workspace Rate Limits endpoint and sets the `fast_itpmca` limiter type's override to 0:

```bash
curl https://api.anthropic.com/v1/organizations/workspaces/$WORKSPACE_ID/rate_limits/$RATE_LIMIT_ID \
    -H 'Content-Type: application/json' \
    -H 'anthropic-version: 2026-10-21' \
    -H "Authorization: Bearer $ANTHROPIC_API_KEY" \
    -d '{"limits": [{"type": "fast_itpmca", "value": 0}]}'
```

`$WORKSPACE_ID` is the workspace's ID, and `$RATE_LIMIT_ID` is the `id` of the organization's rate-limit entry to override. The API key goes in the `Authorization` header as a bearer token. Replace `type` and `value` with the limit you actually want; `null` as the value clears an override. Limiter types you don't name stay as they are, and the change takes effect within about an hour.